A product manager at a language-exchange app writes "move to the new version" in the sprint plan. One engineer reads that as switching to a newer Claude model. Another reads it as updating the Python library that the app installs. They start arguing over which guide to open.

These are separate jobs with separate guides. An Anthropic SDK major-version upgrade guide covers upgrading the SDK package itself across a major version, such as the Anthropic Python SDK going from 0.x to 1.x. That one is at `https://github.com/anthropics/anthropic-sdk-python/blob/main/MIGRATION.md`, and it lists the breaking changes, the new minimum Python version and the upgrade command.

Changing models is covered by the per-model migration guides, which are listed on platform.claude.com. The manager confirms that she meant the installed library, so the team opens the SDK guide.